**Design note: how AI Fluency for Creative Work puts the two loops to use**

Anthropic's 4D Framework arranges its four competencies as Two Nested Loops. Description and Discernment make up the inner loop, which runs inside the work. Delegation and Diligence make up the outer loop, which runs around it.

Claude Academy's course AI Fluency for Creative Work uses these loops differently, giving each its own job:

- The **inner loop** is for articulating your own creative practice.
- The **outer loop** is for making decisions about the role that AI plays in that practice.

Understanding this use of the loops is one of three stated outcomes of the lesson titled "The 4D Framework". The other two are describing the four AI Fluency competencies and recognizing the Two Nested Loops, including how both of them work in action. The lesson's video, which runs 12 minutes, looks at the competencies one by one and shows how they combine into the loops.

The inner loop's job becomes concrete in the lesson right after "The 4D Framework", where the subject is the learner's own practice. Learners produce three descriptions: what they make, how they make it, and how they work. They then turn these descriptions into standards to evaluate against. A ceramicist taking the course, for example, would describe her pieces, her methods and her working habits, and would then convert those accounts into standards for evaluation.